On a cold instance whose network is still coming up, the Claude apps gateway may start before its Postgres database is reachable. A gateway that then completes boot needs nothing changed. One that exits with `could not connect to Postgres` needs its network path and `store.postgres_url` (one host only) verified, and `store.connect_timeout_seconds` raised if attempts are timing out instead of being refused. The first sign in the log is `could not connect to Postgres at boot, attempt 1 of 3`. This reading doesn't apply when the reason is `remaining connection slots are reserved`, which points to too many connections.